**Rules for tag values in the beta Organization API**

Between 1 and 256 characters is the allowed length of a tag value string in the Claude API's beta Organization API. The string may not begin or end with whitespace, may not start with `anthropic:` in any mix of upper and lower case, and may not contain control, line-break, invisible or blank-looking characters. For a project's tags, `null` is also permitted and removes the value of a key. A value outside these rules produces HTTP status 400 with the error code `invalid_tag_value`.